**Q: We can spend more to make our Claude agent faster, just not endlessly. Is there something between "free" and "unlimited"?**

Yes. `/claude-api latency-optimize` offers two limits looser than its "No extra cost" default, and the middle one fits you. "Up to double today's cost" keeps total cost per task within twice the current figure, so a task that costs $0.04 today may cost up to $0.08. The loosest option, "No cost limit", makes latency the priority whatever each task costs.

Both describe what a task may cost once changes are in place. Neither approves spending on test runs: nothing billed runs without your separate yes, and a testing budget you name covers the runs inside it and nothing beyond.